Archive Federation Issuer in the Claude API is idempotent. Sending `POST /v1/organizations/federation_issuers/{federation_issuer_id}/archive` a second time for an issuer that is already archived returns that issuer, and its `archived_at` value is the original one from the first archiving. A federation issuer here means an external OIDC identity provider registered for the organization.